An IT technician at a hotel chain maintains an offboarding tool. When one agent leaves, it takes that person out of a phone supervision group. At the end of a season, the manager wants it to clear a whole group's supervisors or supervised staff at once. The technician asks whether that needs an extra permission.

It does not. In the Zoom plugin's granular OAuth scopes reference (anthropics/knowledge-work-plugins), one Zoom Phone scope is listed for two monitoring group endpoints. `phone:delete:monitoring_group_member:admin`, or its counterpart `phone:delete:monitoring_group_member:master`, covers both:

- "Remove a member from a monitoring group"
- "Remove all monitors or monitored members from a monitoring group"

The scope the tool already uses to remove one departing agent is the same scope listed for the bulk removal. Deleting the group itself is a different endpoint, listed with `phone:delete:monitoring_group:admin` or `:master`.